**What `claude --resume` and `claude --continue` restore**

`claude --resume` and `claude --continue` bring back a Claude Code session along with the tasks scheduled through `CronCreate`. Two kinds are left out: recurring tasks that have expired and one-shot tasks whose time has passed. Session-scoped tasks are also lost if you exit between turns by choosing `Exit and stop tasks`. To restart a self-paced loop, where Claude chooses each interval, or any other loop you lost, rerun your earlier `/loop` command after resuming.